# Exercises: walking local sessions with the Compliance API

These problems concern two Claude Compliance API endpoints for local sessions, which run on users' machines: the list, `GET /v1/compliance/apps/sessions/local`, and the transcript, `GET /v1/compliance/apps/sessions/local/{session_id}/messages`.

**1.** Why does this request fail?

```text
GET /v1/compliance/apps/sessions/local?created_at.gte=2024-03-01T00:00:00
```

*Answer.* The timestamp lacks a UTC offset, which this list requires, so it returns a 400 with `created_at.gte: Input should have timezone info`. RFC 3339 forms such as `2024-03-01T00:00:00Z` or `2024-03-01T00:00:00+00:00` fix it. An unparseable value would also return a 400 `invalid_request_error`.

**2.** A loop over the list waits for `has_more` to equal `false`. What is wrong?

*Answer.* Session endpoints don't return `has_more`. Send each `next_page` back unchanged as `page`, and finish when `next_page` is `null`. The `has_more` test suits the other endpoints that use `page` tokens.

**3.** A script takes `next_page` from the list and sends it to the transcript endpoint. Predict the response.

*Answer.* It is a 400 `invalid_request_error`: `The page parameter is not a valid cursor for this request.` Tokens from a different endpoint or parent organization can't be decoded, and neither can shortened or edited ones. The intact value must go back to the endpoint and session that issued it.

**4.** A walk (one pass through a transcript's pages) began at 09:00 Tuesday. Its latest cursor arrived at 20:00. Is that cursor usable at 10:00 Wednesday?

*Answer.* No. The 24 hours run from the start of the walk, so the reply begins `The page cursor has expired.` Restart without `page`. The new walk follows the retention boundary at its own start and omits messages that have since aged out.